MCP connector is the name of a feature that Anthropic added to the Claude API in beta on May 22, 2025. It allowed a developer to connect to remote MCP servers, with the connection made directly from the Messages API. It was one of several betas released that day, alongside the Files API, the code execution tool and interleaved thinking.